On Friday, Tomás ran four test prompts against his invoice-parsing skill in Claude Code, giving each one to its own subagent. On Monday he wanted to compare how long each run took and how many tokens it used, but he had written nothing down and could not find the figures.

They were shown once and then lost. In Claude Code, when a subagent task finishes, the task completion notification includes `total_tokens` and `duration_ms`. These values aren't persisted anywhere else, so anyone evaluating an Agent Skill has to save them immediately.

For his next round, Tomás copies the two values into the run's `timing.json` as soon as each notification arrives:

```json
{
  "total_tokens": 84852,
  "duration_ms": 23332
}
```

He does this for the runs with the skill and for the baseline runs without it, so the two can be compared.